**`/v1/messages` as the applicable endpoint for adaptive thinking data handling**

`/v1/messages` is named as the applicable endpoint for adaptive thinking's data-handling eligibility on Claude Platform, and no other endpoint is named with it. That eligibility has two parts: HIPAA, and zero data retention, the second subject to restrictions for Covered Models. Adaptive thinking, in which Claude judges for every request whether reasoning would improve the answer, is therefore described as HIPAA and zero data retention eligible for calls sent to that one path.